Every time a podcast-editing service redeploys, the Node process that runs its agent's commands has to be stopped, and the developer has been adding `process.exit()` calls by hand. That process is a TypeScript `EnvironmentWorker`, the SDK helper that executes tools for a self-hosted Managed Agents (beta) environment. Its `.run()` method loops until cancelled, and cancellation arrives through the `signal` option. Create an `AbortController`, hand the worker `ctrl.signal`, and abort on both SIGTERM and SIGINT, so that a deploy system's stop request and a Ctrl-C in the terminal each end the loop.

```typescript
const ctrl = new AbortController();
process.once("SIGTERM", () => ctrl.abort());
process.once("SIGINT", () => ctrl.abort());

await new EnvironmentWorker({
  client,
  environmentId,
  environmentKey,
  workdir: "/workspace",
  signal: ctrl.signal
}).run();
```

Here `client` is `new Anthropic({ authToken: environmentKey })`, and the class is imported from `@anthropic-ai/sdk/helpers/beta/environments`.